Nadia works in a huge monorepo, and her team has built its own search tool that knows which paths matter. To point Claude Code at a file, she runs that tool in a second terminal and pastes the path into the prompt. She would like the suggestions in the prompt to come from the tool directly.

The setting `fileSuggestion` supplies `@` file autocomplete from your own command. It can go in any settings file: `~/.claude/settings.json`, `.claude/settings.json`, `.claude/settings.local.json`, or managed settings. Nadia adds it to the project file and points it at the team's tool. One interaction is worth knowing: the setting `disableAllHooks` turns off a custom `@` file suggestion command, along with hooks and a custom status line.